Anthropic's published agent-loop range for prompt caching on the Claude API describes a several-fold reduction in cost at high cache hit rates. An agent loop here is a multi-turn task that resends its growing conversation on each turn. In a cost review the range works as a sanity bound: after estimating the caching ceiling, meaning the most that caching could save, compare the result against it. Current figures are on Anthropic's Cost Optimization page.